A build engineer keeps one shared list of request headers for a tool that edits trace-export settings on several clouds. While adding AWS support, he asks whether the AWS call needs a line that the other platforms leave out, besides the signing options.

It does. For Update a Telemetry Destination, the beta Claude API operation that changes an organization's OTLP/HTTP endpoint for OpenTelemetry spans, the curl request on Claude Platform on AWS identifies the workspace with this header:

```bash
-H "anthropic-workspace-id: $ANTHROPIC_AWS_WORKSPACE_ID"
```

The equivalent requests to the direct Claude API (`api.anthropic.com`) and to Google Cloud (Anthropic managed) don't send `anthropic-workspace-id`. He therefore puts it in the AWS branch of his tool, next to `x-amz-security-token`, and fills it from `ANTHROPIC_AWS_WORKSPACE_ID`. Which workspaces the destination covers is changed with the `workspaces` field in the JSON body.